An observatory's analysis agent accumulates an enormous conversation of observation notes over a night. At some point every turn follows the same loop: the short follow-up gets a 404, the full resend succeeds, and the next follow-up gets a 404 again.

With message threads (Messages API beta, header `message-threads-2026-08-12`), a continue request that still returns a 404 right after a replay suggests the API might be unable to store that conversation, for example because it is very large. The way out is to send the conversation as an ordinary request without the `thread` field.

The SDK thread helper makes that switch when it is created with `unsupported_request_behavior` set to `continue_unthreaded` (spelled differently in some SDK languages). Without that setting, it replays on every turn. With async tools, a repeated 404 can instead come from a `tool_result` block with `status: "running"` or a later one for that call.